Tables in docx-js, the `docx` npm library, need their widths declared twice, according to Anthropic's docx skill. The table takes `columnWidths`, and every cell also takes a `width`, with both expressed in `WidthType.DXA`. The PERCENTAGE type is to be avoided because it breaks in Google Docs. The column widths must add up to the table width. For shading, the skill calls for `ShadingType.CLEAR` and warns never to use `SOLID`, which renders black.